**`web_search_20250305` and `web_fetch_20250910`**

`web_search_20250305` is the basic version of Claude's web search server tool, and it is the only version on Google Cloud Vertex AI (no `_20260209` dynamic filtering) and on Microsoft Foundry Hosted on Azure deployments. Web search is generally available on the Claude API, Claude Platform on AWS, Vertex AI and Foundry, but not on Amazon Bedrock. `web_fetch_20250910` is the basic web fetch version and the only one on Foundry Hosted on Azure. Web fetch is generally available on the Claude API, Claude Platform on AWS and Foundry, while Bedrock and Vertex AI lack it.